Continuous polling is optional when tool execution for Claude Managed Agents runs on your own infrastructure. The worker can stay idle until Anthropic reports that a session run has begun, then claim everything waiting in the self-hosted environment's work queue, service each claimed item, and finish when the queue is empty. The trigger for this pattern is a webhook subscribed to the `session.status_run_started` event, and the receiver must verify each delivery before it starts draining. This approach is called webhook-driven wake.